**Q: I've reached Act 6 of the Research Desk workshop. Which TODO do I fill in?**

None. Act 6, "The standing desk", is one of the acts in the Research Desk workshop (`research-desk` in Anthropic's `anthropics/cwc-workshops` repository, built on Claude Managed Agents) that has no `TODO(workshop-N)` stubs, the numbered gaps in the code that participants fill in during other acts. In the web console, open **Deployments → Create weekly memo**, then click **Run now**.

Deployments is a research-preview surface, so the step may error. The request behind it lives in `src/lib/preview.ts`. If deployments return 4xx errors, the workshop's advice is to check the request shape in that file against the current docs.